**Getting consistent output from Claude without external tools**

"Create distinctive, production-grade frontend interfaces with high design quality," reads the description of the frontend-design skill. It shows how a skill can rely only on Claude's built-in capabilities, with no outside tools, and use embedded style guides, brand standards, templates and a quality checklist before finalizing to keep output uniform. The same approach covers documents, presentations, apps, designs and code, and there are related skills for docx, pptx, xlsx and ppt. Anthropic's guide to building skills for Claude calls this category document & asset creation.